Amara maintains a documentation server that offers tools, readable resources and prompt templates. She wants to ask the user which product edition they mean, and needs to know at which moments she may interrupt with that question.

The Model Context Protocol (MCP) proposal SEP-2322, "Multi Round-Trip Requests" (created 2026-02-03, Final), answers this. Building on SEP-2260, it further restricts when a server can make requests of the client. A server MAY reply with an `InputRequiredResult`, the result that asks for more input, to exactly four client requests: `GetPromptRequest`, `ReadResourceRequest`, `CallToolRequest` and `GetTaskPayloadRequest`. Servers MUST NOT send it on any other client request.

Amara can therefore ask about the edition when a client fetches a prompt, reads a resource, calls a tool or retrieves a task payload. The SEP describes this reduced scope as a breaking change, and the current MCP specification holds the authoritative requirements.